An engineer at a hotel booking service has a fresh credential for the private link between Claude and the reservation tools. He needs it in the cluster without typing the value into the command itself.

For a Claude Enterprise MCP tunnel on Helm where you store the connect token yourself, this command prompts for the token, reads it silently, and pipes it through stdin into a new Secret under the key `connect-token`:

```bash
(
  printf 'Connect token: '; read -rs TOKEN; echo
  [ -n "$TOKEN" ] && printf %s "$TOKEN" |
    kubectl -n mcp-tunnel create secret generic "tunnel-connect-$(date +%Y%m%d%H%M)" \
      --from-file=connect-token=/dev/stdin
)
```

An empty entry creates nothing. The Secret's name carries a timestamp, and `kubectl` prints it so that he can set it in `tunnel.connectTokenSecret`. An install with a different install name uses that name in place of `mcp-tunnel`.